Every laptop at Aisha's fintech startup runs a recent Claude Desktop, and she is tired of making two edits days apart whenever an approved server entry changes. She delivers the configuration from a bootstrap server.

In Claude Desktop 20.24353.0 or later, she can replace an entry in `sshHostAllowlist`, the list of hosts allowed for SSH remote sessions, in one change. An app that is already open applies it without a restart.

She should not bundle the replacement with any other change that needs a restart. If she does, the app removes the old entry at once and adds the new entry only at that restart, so neither entry applies in between. For devices on earlier versions, the two-step method applies to lists from a bootstrap server or the admin console: add the new entry first, and remove the old one after Claude Desktop has restarted.